**Decision Guide: Diagnosing a Failed Zoom REST API Call**

This guide follows `build-zoom-rest-api-app`, the Zoom REST API reference skill in the Zoom plugin for Claude (`anthropics/knowledge-work-plugins`). Begin with the symptom.

**The response is "401 Unauthorized".** The skill attributes this to an expired token or wrong scopes. Check both, using its `concepts/authentication-flows.md` document.

**The response says "Invalid token" and the request passes a userId.** Look at the app type. A User OAuth app must use the `me` keyword, and this error points to a User OAuth app that is sending a userId where `me` is required. The fix is not universal: Server-to-Server (S2S) OAuth apps are under the opposite rule and must not use `me`.

**The response is "429 Too Many Requests".** Read the response headers to find the reset time. When working out which limit was hit, avoid assuming that one global rule applies. The skill cautions that limits can differ by endpoint and may be enforced per account, per app or per user. Its recommended defenses are to implement backoff, to regard quotas as possibly shared across the whole account, and to watch headers such as `X-RateLimit-Remaining`.

**The request identifies a meeting by UUID rather than Meeting ID.** Inspect the UUID string. If it starts with `/` or contains `//`, it must be double-encoded. The skill covers this rule, along with the `me` rules, in `concepts/api-architecture.md`.